`/loop` is a Claude Code command, added in version 2.1.71, that runs a prompt or slash command on a recurring interval:

```
/loop 5m check the deploy
```

Version 2.1.71 also added cron scheduling tools for recurring prompts within a session. Claude Code 2.1.72 followed with the `CLAUDE_CODE_DISABLE_CRON` environment variable, which immediately stops scheduled cron jobs mid-session.